**Process steps in prompts for Claude**

Process steps are specific steps, written into a prompt, for Claude to follow. The Claude Academy course Building with the Claude API describes them as one of two main ways to be specific, alongside listing qualities for the output. They are particularly useful in two situations: when Claude should think through a problem systematically, and when it should consider multiple perspectives before arriving at a final answer.